**Showing a specific page of a local app in the Claude Desktop preview**

To see one particular page of a locally served app, such as its settings screen, let the preview open first and then ask Claude in the Code tab session to navigate there. Adding the page's path to the preview configuration doesn't work for local servers. In `.claude/launch.json`, a `url` that points to a localhost address must have no path, and one that includes a path is reported as a configuration error.